# An event log as application state: the road trip planner

The road trip planner, in `managed-agents/roadtrip-planner` of the anthropics/claude-quickstarts repository, is a Next.js chat that sits directly on a Claude Managed Agent session. It has no chat framework and no database, so the session's event log is the app state. The quickstart teaches four features: session event streaming (`event_deltas`), vault credential `injection_location`, per-session `agent_with_overrides`, and `multiagent` coordinator rosters.

Two kinds of data reach the browser. Buffered events are the entries of the session's log. Previews are early signals on the stream, such as the reply arriving token by token, and they are never persisted. The stream is a tail, not a replay. For that reason the client re-fetches the event log through `/api/session` each time its EventSource connects or reconnects, and trusts the tail only afterward. The project's CLAUDE.md calls this fetch "the entire resume story" and says not to optimize it away.

Previews are treated as speculative. The SDK accumulator holds a snapshot of the message in progress, and three rules govern it:

- The snapshot retires when the buffered `agent.message` with the same id lands in the log.
- An orphan `event_delta`, which appears when the client attaches mid-generation, is dropped.
- A `span.model_request_end` that errored discards the open snapshot.

Rendering follows one path. A single fold in `src/lib/transcript.ts` produces both the history shown at first paint and the live streaming state. When a new event type should appear on screen, it is added to that fold and never to a second mapping.